Priya runs IT finance at a logistics company on a Claude Enterprise plan. Her quarterly review shows that Claude spending rose, and her director wants to know which employees are behind most of it.

The Get Per-User Cost endpoint answers this question. `GET /v1/organizations/analytics/user_cost_report` returns cost in USD for each user across a date range, ranked by spend, so the biggest spenders come first by default. Two conditions apply: the organization must be on a Claude Enterprise plan, and the API key must carry the `read:analytics` scope.

```
GET /v1/organizations/analytics/user_cost_report?starting_at=2026-03-01T00:00:00Z&ending_at=2026-04-01T00:00:00Z
```

One request may span at most 31 days, so a quarter takes several calls. The endpoint is a legacy report, and a brand-new integration should use `GET /v1/organizations/analytics/cost` instead. It also counts only cost attributed to a user account.